A podcast-production service has agents write show notes, one session per episode. The developer already uploads with `client.files.upload` in Python and expects that narrowing a file listing to one session needs nothing extra.

It needs a header. In Claude Managed Agents (beta), a session's output files are found through the Files API by passing the session ID as `scope_id`. Filtering that way requires the `managed-agents-2026-04-01` beta header on the list request itself. SDK and CLI calls therefore use the `beta` namespace for this step and pass the header explicitly:

```python
files = client.beta.files.list(
    scope_id=session.id,
    betas=["managed-agents-2026-04-01"],
)
```

The parameter's spelling varies by SDK: Java uses `scopeId`, PHP `scopeID`, and C# and Go `ScopeID`. With an ID in hand, the Python call `client.files.download` fetches the show notes.